**Reading the sample "Engineering" RBAC Group**

A group called `"Engineering"` is the sample returned for `GET /v1/organizations/rbac_groups/{rbac_group_id}` in the Claude API, and that label is stored in the `name` field. The value `"direct"` in the same sample belongs to `source_type`. Times are written as strings such as `"2024-10-30T23:58:27.427722Z"`, the form used by the fields `created_at` and `updated_at`. The endpoint behind this reply is Get RBAC Group, one part of the RBAC Groups API, which only Claude Enterprise organizations can use.